**Q: `Sandbox settings not changed` from `/sandbox` in Claude Code, and the message says nothing about bad JSON. Options?**

There are two. The error means Claude Code couldn't save your Bash sandboxing change to `.claude/settings.local.json`, the file that `/sandbox` writes to. When the stated reason is something other than invalid JSON, you can restart Claude Code in a folder you can write to. Alternatively, set the `sandbox` keys in `~/.claude/settings.json`.

Check the wording of the reason first. These two fixes cover every reason except one that starts with `Invalid JSON syntax in settings file`, which you resolve by correcting the JSON in `.claude/settings.local.json`.